**Prompt cache read billing for Claude Fable 5.1**

A prompt cache read is an input token that the Claude API serves from the prompt cache. On Claude Fable 5.1, such reads cost $0.25 USD per million tokens, which is 2.5 percent of the model's input price. Cache read prices differ by model, so this number should not be applied to other Claude models. The low rate affects compaction, the step of condensing a long conversation. Compacting early to cut spending can be the wrong trade-off between cost and intelligence, so experiment with later compaction points.